A student hand-edits `~/.claude.json`, leaves a stray character in it, and goes to bed. Her flashcard generator, a TypeScript Agent SDK script with an automatic retry loop, fails the same way all night.

The script can stop at the first attempt by reading `startup_failure_reason` on the result message. The value `config_file_invalid` means `~/.claude.json` isn't valid JSON. Claude Code leaves the file unchanged, so a retry fails identically until someone repairs it. The value requires TypeScript Agent SDK v0.3.318 or later and Claude Code v2.1.318 or later.

```typescript
for await (const message of query({
  prompt: "Hello",
  options: {
    env: { ...process.env, CLAUDE_CODE_STARTUP_FAILURE_RESULTS: "1" },
  },
})) {
  if (
    "startup_failure_reason" in message &&
    message.startup_failure_reason === "config_file_invalid"
  ) {
    console.error("Repair ~/.claude.json, then run again.");
  }
}
```

The `env` setting makes the result arrive for every startup failure reason.